# How to fetch a plugin marketplace with curl

These steps read one plugin marketplace through the Get Plugin Marketplace endpoint of the Claude API. The endpoint belongs to the Plugins API, which works for Claude Enterprise organizations only. Claude Platform (Claude Console) organizations and organizations with HIPAA readiness enabled cannot use it.

**1. Pick a credential.** Three combinations of key and scope are accepted:

- an Admin API key with the `read:plugins` scope
- an Admin API key with the `read:org_audit` scope
- a Compliance Access Key with the `read:compliance_org_data` scope, which is accepted only while the Compliance API is enabled

Put the key in the `ANTHROPIC_API_KEY` environment variable.

**2. Set the marketplace ID.** The ID is a string that starts with `marketplace_`, and it fills the `marketplace_id` segment of the path.

```bash
export MARKETPLACE_ID=marketplace_01HxQ3v9KpZ2mTn8RwLc4Ys7
```

**3. Send the request.** The key goes in the `Authorization` header as a bearer token.

```bash
curl https://api.anthropic.com/v1/organizations/plugin_marketplaces/$MARKETPLACE_ID \
    -H 'anthropic-version: 2026-10-21' \
    -H "Authorization: Bearer $ANTHROPIC_API_KEY"
```

**4. Check the headers if you adapt the command.** You may add `anthropic-beta: ce-plugins-2026-09-01`; the endpoint accepts it but does not demand it. The command above omits that beta header, and for that reason it has to include `anthropic-version`. A request with no beta header must always send `anthropic-version`.

**5. Read the result.** A 200 response carries a `PluginMarketplace` object for the marketplace you named.